A calendar app for retail tenants wants to send different parts of a sublease summary to different screens. The developer currently splits Claude's prose on blank lines, which breaks whenever the paragraphs shift.

Asking Claude Opus 5.6 to output each part of the summary inside XML tags solves this. The prompt requests bullet points nested within an XML header per topic and shows an example such as `<parties involved>` with its closing `</parties involved>`. A post-processing step can then parse each part out by its tag. In Python, with the model's text in `sublease_summary`:

```python
import re

match = re.search(
    r"<parties involved>(.*?)</parties involved>", sublease_summary, re.DOTALL
)
parties = match.group(1).strip() if match else None
```

The result is a structured summary in which every agreement follows the same pattern, and the structure can be adapted to the screens that the app needs.